An audit associate named Kwame needs to trace individual items for a client: one bill and its sign-offs, a few card charges, a supplier record and any credits from suppliers. He wants to know whether Claude can reach records at that level in Ramp.

The NumbersGame Ramp plugin, which gives accounting firms read-only access to a client's Ramp business in Claude, has ten search and lookup tools:

```
ramp_search_bills
ramp_search_transactions
ramp_search_reimbursements
ramp_search_vendors
ramp_get_bill
ramp_get_bill_approvals
ramp_get_vendor
ramp_list_gl_accounts
ramp_list_accounting_fields
ramp_list_vendor_credits
```

Four search, three get and three list. Through the plugin Kwame can search bills, card transactions, reimbursements and vendors, open a bill with its approval chain, and list GL (general ledger) accounts and accounting fields, without changing any of them.